**`prependPlugins` in Claude Code**

`prependPlugins` lists the managed plugins whose mods run before every mod a user installs. The mods run in the order of the list. One entry needs attention: when you set this key in managed settings, the settings your organization deploys, name `sec-default@builtin` in the list to keep the built-in guard. Below, `acme-guard@acme-tools` comes first and the guard second.

```json
{
  "prependPlugins": ["acme-guard@acme-tools", "sec-default@builtin"]
}
```